Losing an attestation's comment permanently on claude.ai's Security posture page takes one step by any member with enough access: clearing that attestation. An Owner who clears it gets the same irreversible result as anyone else. The ability belongs to the **Owner** and **Primary owner** roles, to custom roles with **Owner access**, and to the **Can manage** setting for Security posture in a custom role, so granting any of these also grants the power to erase comments this way.